**Worked example: tracing proxy impersonation on a Claude Enterprise MCP tunnel**

An MCP tunnel encrypts Claude's requests between Anthropic and an organization's proxy. This example asks what an attacker needs in order to read them.

Start with the check that Anthropic performs. It verifies the proxy's server certificate against the tunnel's certificate authority (CA) certificates, counting only those that are unrevoked and unexpired. A tunnel with no CA certificate gets no connection. The CA's private key and the server certificate's private key remain with the organization.

Impersonation means running a proxy that passes this check. There are three ways in.

**Steal a connect token and a key.** The connect token authenticates a tunnel client. Paired with either private key, it lets the attacker run a trusted proxy.

**Steal a connect token and a setup token.** No existing key is needed, because the attacker can add a new CA. Revoke the setup token after setup, whether the install uses Helm or Docker Compose.

**Take over an Owner.** An Owner or Primary Owner can create both tokens, so that person's claude.ai session is enough.

In each case the attacker reads the requests along with their OAuth tokens. A compromised content delivery network (CDN) at Anthropic could follow the second or third path by capturing both tokens in transit or an Owner's session. It could then add its own CA and receive requests, which the TLS session does not stop.

Suppose an administrator finds that both tokens may have been exposed. That calls for the compromise response, as would exposure of a private key or an Owner's account. Exposure of one kind of token calls for the leak response.